**Q: Set the rule ID, the token path and the workspace ID. The Anthropic SDK still isn't federating. What's missing?**

The organization ID. The SDK performs a Workload Identity Federation (WIF) token exchange on Claude Platform directly from environment variables, with no constructor arguments, only when three things are all set: the rule, the organization and one identity token variable.

```bash
export ANTHROPIC_FEDERATION_RULE_ID=fdrl_...
export ANTHROPIC_ORGANIZATION_ID="<your organization UUID>"
export ANTHROPIC_IDENTITY_TOKEN_FILE=/var/run/secrets/anthropic.com/token
```

`ANTHROPIC_IDENTITY_TOKEN` can stand in for the file variable. The organization's UUID appears on the Organization page in the Claude Console. `ANTHROPIC_WORKSPACE_ID` plays no part in activation: the SDK reads it, but the path switches on with or without it.